# Worked Example: Updating a Salesforce Record Through Three-Layer Discovery

An agent built as a Model Context Protocol (MCP) host has hundreds of tools available, and a user asks it to change a Salesforce record. The host uses progressive discovery, which loads tool definitions into context only when needed, in its common three-layer form: catalog, inspect, execute.

**Layer 1, catalog.** The host exposes a small set of meta-tools for searching capabilities. The model sends a natural-language query to `search_tools` and gets back names with one-line descriptions, nothing more.

```typescript
search_tools({ query: "update salesforce record" })

→ [
    { name: "salesforce_updateRecord", description: "Update fields on a Salesforce object" },
    { name: "salesforce_upsertRecord", description: "Insert or update based on external ID" }
  ]
```

**Layer 2, inspect.** Having picked a candidate, the model requests the full definition (input schema, output schema, documentation) of that tool only.

```typescript
get_tool_details({ name: "salesforce_updateRecord" });
```

```json
{
  "name": "salesforce_updateRecord",
  "description": "Updates a record in Salesforce",
  "inputSchema": {
    "type": "object",
    "properties": {
      "objectType": {
        "type": "string",
        "description": "Salesforce object type"
      },
      "recordId": { "type": "string", "description": "Record ID to update" },
      "data": { "type": "object", "description": "Fields to update" }
    },
    "required": ["objectType", "recordId", "data"]
  }
}
```

**Layer 3, execute.** The model now knows the interface, including the three required fields, and calls the tool. The schema for `salesforce_upsertRecord` never entered the context.

Token usage drops dramatically under this pattern. Tool selection can also become more accurate, since the model weighs a few relevant candidates instead of scanning hundreds of irrelevant ones. The same three layers hold whatever retrieval mechanism is used: a host that prefers embeddings or a subagent swaps the mechanism inside the catalog layer.